The `anthropic` and `option` packages are the two imports that appear when a Go program sets up a Claude API client with Anthropic's Go SDK.

```go
import (
    "github.com/anthropics/anthropic-sdk-go/v2"
    "github.com/anthropics/anthropic-sdk-go/v2/option"
)
```

The first path provides `anthropic`, home of `anthropic.NewClient` and `anthropic.MessageNewParams`. The second path provides `option`, whose functions, such as `option.WithAPIKey` and `option.WithHeader`, are client options passed as arguments to `anthropic.NewClient`.